Reviewing a colleague's agent, Kenji notices that the approval list contains plain `get_temperature`. The colleague also registered a second server under the key `sales.reports` and isn't sure how to write the names of its functions in that list.

The Claude Agent SDK's `allowedTools` option pre-approves a custom tool by its fully qualified name, which follows the convention `mcp__{server_name}__{tool_name}`. The `{server_name}` part is the key given to the MCP server in the `mcpServers` option. With `mcpServers: { weather: weatherServer }` in TypeScript, where `weatherServer` holds the `get_temperature` tool, the correct entry is `mcp__weather__get_temperature`.

Keys with characters such as `.` or spaces need one adjustment: those characters are replaced with `_` when writing `{server_name}`. A tool called `get_totals` under the key `sales.reports` is therefore listed as `mcp__sales_reports__get_totals`. In Python the same convention applies to `mcp_servers` and `allowed_tools`.